Functionize MCP, a plugin in the Claude marketplace on claude.com, includes two skills. One is named `functionize` and the other is named `functionize-prompting`. Both are listed as included components, together with a Functionize connector. The listing describes the plugin's bundled skills as being for driving the hosted Functionize MCP server well.